**Q: After Claude responds to one test input, what should I record for that case? I'd like a consistent structure.**

The Python evaluation pipeline in the Claude Academy course "Claude with Amazon Bedrock" handles this in `run_test_case`. The function calls `run_prompt`, which merges the test case into the prompt template and returns Claude's output. It then grades the result and returns a dictionary with three keys:

```python
def run_test_case(test_case):
    output = run_prompt(test_case)
    # TODO - Grading
    score = 10
    return {"output": output, "test_case": test_case, "score": score}
```

`output` holds Claude's response, `test_case` holds the original test case definition, and `score` holds the grade. In this version the score is a hardcoded placeholder of 10, to be replaced once real grading logic is written.